The build of a knitting-pattern helper stops at an import line. Its author listed a new dependency in the manifest so the app could reach Claude through Apple's framework, but the target itself was never told about it.

Installing Claude for Foundation Models, the beta Swift package that requires Xcode 27 (beta) and an OS 27 beta, has three steps. First, declare the package in `Package.swift`:

```swift
dependencies: [
  .package(url: "https://github.com/anthropics/ClaudeForFoundationModels.git", from: "0.1.0")
]
```

Xcode offers an equivalent route: choose **File** > **Add Package Dependencies…** and enter the repository URL.

The second step is the one the author skipped, which is adding `ClaudeForFoundationModels` to the dependencies of the target. Third, import the package next to Apple's framework in the Swift files that use it:

```swift
import FoundationModels
import ClaudeForFoundationModels
```